**One of our services is moving from Claude Mythos 5 over to Claude Fable 5.1. Same tier, same token price, so it's a one-line ID change, right?**

The ID is one line, but `claude-fable-5-1` brings three breaking API changes relative to both Claude Mythos 5 and Claude Fable 5:

1. Forced tool use, meaning `tool_choice` of `any` or `tool`, returns a 400.
2. Thinking blocks are bound to the model that produced them. Only Claude Mythos 5.1, Claude Fable 5.2 and Claude Mythos 5.2 can also read them, and other models drop them.
3. Editing earlier turns invalidates thinking blocks, a behavior named "preserved thinking". Edited history might or might not get a 400.

Search the service for forced tool calls, model switching and history rewriting before you deploy.